**We ship everything to our Linux servers through our own packaging pipeline, which strips binaries by default. Is that a problem for the Claude Desktop SSH programs we preinstall?**

Yes. The remote server and Claude Code files that you preinstall in `/usr/libexec/claude-desktop-ssh` for Claude Desktop's SSH remote sessions must stay exactly as you downloaded them. Turn off any packaging step that strips or rewrites programs for these two files.

You can confirm the result on the host. Run `sha256sum` on both installed files and compare the output with the checksums that you kept from the download. If either one differs, run neither file. Delete the wrong file as root, install it again from the unmodified download, and repeat the check of owners, modes and checksums.